**Q: How do I know my LLM judge grades sentences the way I would? And what do I do if it doesn't?**

Check it against your own grading before you trust it with free text. Take a handful of saved answers from your Claude eval, grade them by hand, and compare your grades with the verdicts from the judge, the second model that decides whether each answer is right. A judge should agree closely with human experts. Where your grade and its verdict differ, revise the rubric, the written rules for what counts as correct and incorrect, so that it's clearer, and then run the judge again. Your expected answers serve as the record of the right answer while you grade.